**Could someone paste a complete, runnable Python snippet that prints how many Claude tokens a file on disk takes up? I learn best from a working example.**

This uses the Anthropic Python SDK's token counting method:

```python
from anthropic import Anthropic

client = Anthropic()
resp = client.messages.count_tokens(
    model="claude-opus-5-6",
    messages=[{"role": "user", "content": open("CLAUDE.md").read()}],
)
print(resp.input_tokens)
```

`open("CLAUDE.md").read()` loads the file's text, which becomes the content of one user message. The call goes to the Claude API's `count_tokens` endpoint, and `resp.input_tokens` holds the number. Replace `CLAUDE.md` with your own path. The result is the count for `claude-opus-5-6`; if you'll run inference on another model, put that model's ID there instead, since counts are model-specific.